**Questions from Developers Testing mcp-server-fhir**

*What does `bun install` add?* Only devDependencies for typechecking and testing. mcp-server-fhir, the experimental FHIR connector in the `anthropics/healthcare` repository, needs no install to run. One of those devDependencies, `@medplum/*`, provides the fake FHIR server that the HTTP tests use.

*Which commands are available?*

```sh
bun run dev      # node stdio, straight from src/ — no build

bun install      # devDeps, for the two below
bun test         # unit + security tests
bun run check    # tsc --noEmit typecheck (JSDoc types over .mjs)
```

*How is the plugin's copy aimed at a FHIR server?* The `"fhir"` entry in the `healthcare` plugin's `.mcp.json` runs `"command": "node"` with `"args": ["${CLAUDE_PLUGIN_ROOT}/servers/fhir/src/index.mjs"]`. An `env` block added to that entry supplies `FHIR_BASE_URL`, the FHIR R4 base URL, and `FHIR_CLIENT_ID`, the organization's SMART client ID. The server is meant for evaluation against test or sandbox servers.

*Can `launch.smarthealthit.org` be used?* Yes, in two ways. The bare `/v/r4/fhir` URL works with no auth. A SMART login against the same host needs a sim-encoded `iss`, which comes from its launcher UI.

*Which addresses does the SSRF guard block?* The server-side request forgery guard works on hostname patterns. Literal private IPs, literal link-local IPs and known metadata hostnames are refused, but a hostname whose DNS answer is a private IP gets through, which the README labels a TOCTOU (time-of-check/time-of-use) issue. Its authors describe the risk as mitigated because the server runs on the user's own machine, and they call full socket-level filtering a follow-up.